**We want Claude's web fetch tool available, but only for certain sites, set once for the organization. Is it all-or-nothing in the Console?**

No. On October 20, 2026, the **Capabilities** page of the Claude Console gained two organization-level controls for admins. With web fetch left on, an admin can set allowed or blocked domains for it, which is what you're describing. An admin can also turn web fetch off entirely.

Turning it off has different effects depending on the product. A Messages API request that includes the web fetch tool fails with a 400 error. In a Claude Managed Agents session, a `web_fetch` call returns an error result to the agent instead.